**Created and deleted events for a Bundle credential**

`ccr_agent_proxy_credential_created` is recorded in the Activity Feed together with `ccr_agent_proxy_rule_created` when a credential is added to a Claude Tag Bundle. `ccr_agent_proxy_credential_deleted` is paired with `ccr_agent_proxy_rule_deleted` when one is deleted. Credential events hold the credential's `id` in `credential_id`. The rule-created event holds it in `injected_credential_id`, and the rule-deleted event holds it in `cascade_trigger_credential_id` when the deletion was made with the beta Claude Tag API.